Ingrid runs IT for a game studio. Its asset-library MCP server uses tokens that last two minutes. When a token expires the server crashes, restarts and crashes again for several minutes, even though her script can fetch a fresh token.

The cause is caching in Claude Desktop on 3P. In a `stdio` entry of `managedMcpServers`, the output of the `envHelper` script, which prints the server's environment variables, is cached. `envHelperTtlSec`, an integer that defaults to 300, is the maximum age in seconds of that cached result, and it applies when the server starts or restarts. If it is longer than the token lifetime, a server that crashed on an expired token can restart with the same cached values until the time is up.

Ingrid sets it at or below the token lifetime:

```json
"envHelperTtlSec": 120
```